# Worked Example: Initialing a Document Hosted on OSF

A user has a PDF hosted on OSF and makes three requests: put my initials on page 2, summarize the document, and produce a new PDF cover sheet. The `view-pdf` skill, part of the PDF Viewer plugin in the GitHub repository anthropics/knowledge-work-plugins, gives Claude instructions that treat these requests differently.

**Getting the right link.** The user first pastes the address of the OSF landing page. The skill accepts any direct HTTPS PDF URL, from hosts such as OSF, bioRxiv or Zenodo, but it calls for the direct PDF link and not the landing page. The user supplies the direct link instead.

**Placing the initials.** The skill's signing workflow begins with a question to the user: what is the path of the initials image? Next comes a call to `display_pdf`, the tool that opens the viewer. Its `formFields` result, returned when a PDF has fillable fields, is checked for signature-type fields, or else the user is asked for a page and position. The user picks the bottom of page 2. The third step is an `interact` call whose `add_annotations` action sets `type: "image"` at those coordinates, and `get_screenshot` closes the sequence by confirming where the initials landed.

**The other two requests.** Both fall on the skill's out-of-scope list. Summarization and text extraction are to be done with the native Read tool instead of the viewer. PDF creation is excluded because the skill works on existing PDFs only, so the cover sheet cannot come from it.

The third item on that list bears on the initials themselves. Certified digital signatures are out of scope, and the skill does image stamping only.